A legal-research company reruns thousands of saved case-analysis chats overnight through the Message Batches API. Its live chat service, working from the same stored histories, keeps failing with a 400 error saying a thinking block "is bound to a different conversation." The nightly job never shows that error, so the developer assumes the stored histories are fine.

That conclusion doesn't follow. The error comes from the prefix check, which fails when the content before a thinking block changed after Claude produced the block, or when a thinking block between others was left out or moved. In Message Batches, an item with `thinking.block_binding.prefix_mismatch_behavior` left unset never receives this 400 error, even when its blocks fail the check. A quiet batch run therefore proves nothing about the histories. An item that sets the field to `"error"` does surface the failure, by resolving as `errored`.